A legal operations specialist inherits a spreadsheet of withheld documents from a previous firm and suspects that some columns are incomplete. Step 1 of the privilege-log-review skill, in Anthropic's claude-for-legal litigation-legal plugin, is a format check that asks whether the privilege log has what it needs. It looks for six fields:

- date
- author
- all recipients (TO, CC and BCC)
- document type
- privilege claimed: attorney-client (A/C), work product (WP) or both
- a description with enough detail to assess privilege without revealing privileged content

Missing fields are flagged for completion before substantive review begins. If her spreadsheet lists only TO recipients, for example, the skill tells Claude to flag the gap first. The recipients matter to the later calls, because a copied third party who is clearly outside privilege breaks confidentiality.